A brevity cap is a prompt instruction that limits how long Claude's replies run. It saves money through shorter replies, which makes it a tradeoff against reply quality rather than a free win. Whoever owns the app should see that tradeoff before accepting the change. The cost saving is best reported together with the change in median reply length, so both sides can be weighed.